Ten events can trigger a hook callback in the Python Agent SDK (`claude-agent-sdk`): `PreToolUse`, `PostToolUse`, `PostToolUseFailure`, `PermissionRequest`, `UserPromptSubmit`, `Stop`, `SubagentStart`, `SubagentStop`, `PreCompact` and `Notification`. Someone porting hooks from the TypeScript Agent SDK should compare event names against this set, since TypeScript has further events that Python lacks. In Python, the ten strings make up the `HookEvent` literal type.

```python
event: HookEvent = "PostToolUseFailure"
```